# How to loop until a Resumable Messages turn ends (Python)

Resumable Messages, in beta on the Claude API, can pause a long turn more than once. Each pause can supply a resumption token. The Python loop below keeps going for as long as that token's type is `available`.

```python
import anthropic

client = anthropic.Anthropic()
user = {"role": "user", "content": "Write a 20,000-word guide to SQL indexes."}
blocks = []
setting = {"type": "enabled"}

for _ in range(4):  # first request plus up to three resumes
    messages = [user]
    if blocks:
        messages.append({"role": "assistant", "content": blocks})

    with client.beta.messages.stream(
        model="claude-opus-5-6",
        max_tokens=32768,
        messages=messages,
        resumption=setting,
        betas=["resumption-2026-10-08"],
    ) as stream:
        response = stream.get_final_message()

    blocks.extend(response.content)

    resumption = None
    if details := response.stop_details:
        match details.type:
            case "max_tokens" | "server_timeout" | "pause_turn":
                resumption = details.resumption

    if not (resumption and resumption.type == "available"):
        break
    setting = {"type": "enabled", "token": resumption.token}
```

The first pass sends no token. Later passes send the token of the response just received. The three stop types in the `match` statement are the ones where the code looks for `resumption`.

The `blocks` list feeds a single `assistant` message for the whole turn, and that message is omitted until a complete block exists. The model and `max_tokens` are left as they were, since a resuming request may alter only the fields that are allowed to change.

The `range(4)` bound is the application's own limit. It matters because the API bills every request that it serves.